`init-firewall.sh` is a script in the Claude Code reference dev container that limits outbound traffic to the destinations it allows. Because a firewall inside a container needs extra permissions, the reference configuration also grants the `NET_ADMIN` and `NET_RAW` capabilities through `runArgs`. Claude Code itself requires neither the script nor the capabilities, so a team can omit them and depend on its own network controls.